**List chats returns no message text. Where is it?**

*Calling the Compliance API chat list for our Claude Enterprise org. Only titles and timestamps come back.*

Retrieval takes two calls. List chats, `GET https://api.anthropic.com/v1/compliance/apps/chats`, pages through metadata only: `id`, `name`, `created_at`, `updated_at`, `deleted_at`, `href`, `model`, `organization_uuid`, `project_id`, `user`, and `tags`. For each `id`, call Get chat messages to obtain the content, attached files, and inline artifacts, which are structured documents Claude generates inside a chat:

```bash
curl --fail-with-body -sS \
  "https://api.anthropic.com/v1/compliance/apps/chats/claude_chat_01H5CWunD7RpVJ5bHa8RCkja/messages" \
  -H "x-api-key: $ANTHROPIC_COMPLIANCE_ACCESS_KEY" \
  -H "anthropic-version: 2026-10-21"
```

Both requests use a Compliance Access Key with the `read:compliance_user_data` scope.